Contextual Embeddings, Contextual BM25 and reranking are the three retrieval methods taught in the Claude Cookbook guide "Enhancing RAG with contextual retrieval" (September 13, 2024). The guide demonstrates them on codebases, yet they are not limited to code. They also apply to other kinds of data, among them internal company knowledge bases, financial and legal content, and educational content.